**The platform team gave me a URL and a key for our gateway and said it fronts Microsoft Foundry. Where does the key go in Claude Code? I assumed `ANTHROPIC_AUTH_TOKEN`, like the Bedrock people use.**

Foundry has its own variable. Put the credential for the LLM gateway (your organization's proxy to the provider) in `ANTHROPIC_FOUNDRY_API_KEY`, and Claude Code passes it to the gateway in the `x-api-key` header. In Bash or Zsh, with your own URL and key:

```bash
export ANTHROPIC_FOUNDRY_BASE_URL=https://llm-gateway.example.com/foundry
export ANTHROPIC_FOUNDRY_API_KEY=sk-gateway-key
export CLAUDE_CODE_USE_FOUNDRY=1
```

In PowerShell, write each as `$env:CLAUDE_CODE_USE_FOUNDRY = "1"`. `ANTHROPIC_FOUNDRY_BASE_URL` replaces `ANTHROPIC_BASE_URL` here. If your gateway expects a bearer token, `ANTHROPIC_FOUNDRY_AUTH_TOKEN` is the alternative, and it overrides the API key when both are set.